A backend engineer at a food-delivery startup gets paged at two in the morning because checkout is failing for some customers. She is tired and would rather describe what she wants to know in plain sentences than work through one monitoring screen after another. Her company's telemetry, meaning the logs, metrics and traces its systems emit, already lives in Datadog.

The Datadog connector on Claude's marketplace at claude.com is meant for this kind of job. Its listed purpose is to "Debug and resolve issues using Datadog telemetry." It lets her analyze, investigate and act on that telemetry directly from Claude using natural language. To set it up, she opens the listing at https://claude.com/marketplace/plugins/datadog-connector and selects "Add to Claude." She can then ask Claude about the checkout failures in ordinary words.